Timeouts and connection limits are among the defaults that the Anthropic Python SDK configures for its HTTP client. A developer who only wants to add a proxy will usually want those defaults to stay. The way to ensure that is to avoid the raw `httpx2.Client` and `httpx2.AsyncClient` classes from `httpx2`, the SDK's HTTP library, and to build the custom client with `DefaultHttpxClient` or its async counterpart, `DefaultAsyncHttpxClient`.

```python
from anthropic import Anthropic, DefaultHttpxClient

http = DefaultHttpxClient(proxy="http://my.test.proxy.example.com")  # SDK defaults kept
client = Anthropic(http_client=http)
```